**Decision guide: where to read about Claude connectors and the Anthropic Connectors Directory**

Connectors extend Claude's capabilities, and Anthropic's material about them is spread over more than one place. The Claude developer docs are now the home of the Anthropic Connectors Directory FAQ, which used to be published in the Claude Help Center. The Help Center still has an article under that FAQ's name, but it holds a relocation notice and links, not the answers.

Match the need to the starting point:

| What you want | Where to start |
|---|---|
| The frequently asked questions about the Connectors Directory | The Connectors Directory FAQ in the Claude developer docs |
| The Partnership FAQ | The "Partnership FAQ" link on the Help Center's relocation notice |
| To use connectors with Claude | "Use connectors to extend Claude's capabilities" |
| To build your own connector on a remote MCP server (MCP is an open standard) | "Build custom connectors via remote MCP servers" |
| To choose between a desktop connector and a web connector | "When to use desktop and web connectors" |
| The policy for Anthropic's software directory | "Anthropic Software Directory Policy" |
| To look through skills, connectors and plugins together | "Browse skills, connectors, and plugins in one directory" |

The five titles in the lower rows are the related articles that the Help Center lists under its relocation notice. When a colleague asks for the Connectors Directory FAQ itself, send them to the Claude developer docs; anyone who starts from the Help Center gets there through the "View the FAQ" link.